**Q: We're about to sign a Claude Enterprise contract. I planned to buy Chat seats for most staff and Chat + Claude Code seats only for engineers. How do I order that split?**

That plan rests on an older seat model. Chat and Chat + Claude Code are legacy seat types and are no longer available for new Enterprise contracts. A new contract uses the single Enterprise seat, which includes Claude Code access for all members along with Claude on web, desktop, and mobile. Engineers and everyone else get the same seat.

HIPAA-ready Enterprise organizations are the exception. They are provisioned with separate Chat and Chat + Claude Code seat types and aren't eligible for the single Enterprise seat billing model.